**`org_uuid`, `role_id`, and `group_id` in Compliance API 404s**

`org_uuid`, `role_id`, and `group_id` are the path IDs taken by the Claude Compliance API's organization, role, and group endpoints. An ID that does not exist, or no longer belongs to a tree the calling key can read, produces a 404 `not_found_error`. IDs go stale because roles and groups can be deleted and organizations can be unlinked from the parent tree. Only the organization message repeats the ID:

```text
The "ce86b5f3-7c16-48b3-a9f3-e1d2c4b8a0f1" organization does not exist or the requester is not authorized to access it.
```

The other two messages are generic: `Role not found.` and `Group not found.`